Ingrid, an IT administrator, scripts the setup of new developer laptops. Her script installs Claude Code, runs it with `--version`, then looks for a JSON file in the home directory and fails because nothing is there.

The file is `~/.claude.json`, Claude Code's global-only store for app state, account details, UI toggles and personal MCP (Model Context Protocol) servers. It has no project version and is not committed to git.

When the file is missing, Claude Code creates it once a session starts or a subcommand runs. It does not create it for `--version` or `--help`, which explains the failure. Ingrid changes her script to run a subcommand before the check:

```bash
claude auth status
```

Starting a session would create the file as well.